**Q:** I've written Rust for years and always put `foo.rs` next to a `foo/` folder. I assume anthropic-sdk-rust does the same. Any other formatting rules I should know?

**A:** It does the opposite. The CLAUDE.md of Anthropic's Rust SDK says that a module with a folder is `foo/mod.rs`, never `foo.rs` beside `foo/`. Its other layout and formatting rules are these:

- Imports from one crate are one `use` statement, which is rustfmt's `imports_granularity = "Crate"`.
- What is inside `json!` is formatted as JSON: `{ "a": 1 }` on one line if it fits, otherwise one key or item on each line.
- `#[path]` is not allowed.
- An `allow(dead_code)` has a reason that says when it can go.